For discovering APIs in the Zoom Meeting SDK on macOS, and for running upgrade drift checks, the partner-built Zoom plugin sends Claude to a single reference map. The direction is given in "Meeting SDK (macOS) Pointers", the plugin's stable pointer for macOS Meeting SDK questions in the `anthropics/knowledge-work-plugins` GitHub repository. Whereas that pointer names `../macos/SKILL.md` as the place to start, the file it names for these two tasks is `../macos/references/macos-reference-map.md`.